Why would Claude attempt a tool call that turns out to be invalid? On the Claude API, the usual explanation is missing information: Claude didn't have enough to use the tool correctly. That diagnosis tells you where to work while you are still developing the integration. Give Claude more to go on in your tool definitions and resend the request. The field to fill out with that extra detail is `description`.